**Q: Connecting a second Google Cloud identity in Claude Tag, and it says a connection "already covers" my host "in this bundle". What does that mean?**

The bundle you picked already contains another Google Cloud connection with the same host listed under **Allowed hosts**, the Google API hosts that a connection is used for. If both listed `storage.googleapis.com`, for example, Claude would never use the new connection for that host, so the dialog tells you. There are two fixes: remove the host that the two connections share, or pick a different bundle for the new identity. You connect identities in the **Cloud roles** section of the **Federated agent access** page, as an organization Owner or an admin with full Claude Tag management permission.